**Q: I built a /counsel-spend-review skill in Claude Cowork. Can it run monthly for all our panel firms without me starting it?**

Yes, through a scheduled task. Either ask Claude to set one up or open Scheduled in the sidebar. A request like this covers it:

```
Set up a scheduled task for the 1st of each month at 8am: run /counsel-spend-review for every firm on the panel and write the variance table and talking points to a subfolder named for the firm.
```

The prep is then waiting before each partner review. If the task uses a folder on your computer, keep the computer on and awake with the Claude desktop app open so Claude can access it.